**The local session transcript I fetched has a strange marker message where I expected the system prompt. Bug?**

That's intended. For local sessions (those on users' machines), Anthropic's Compliance API does not include the system prompt, and a marker message takes its place. Other omissions work like this:

| Omitted item | Affected transcripts |
| --- | --- |
| Tool definitions | Local and remote |
| MCP server configuration | Local and remote |
| Citation metadata on `text` blocks | Local |
| System prompt | Local |

Remote sessions are the ones that run in the cloud. Tool activity still appears in both kinds of transcript, even though the definitions of the tools do not.